In self-hosted Claude Managed Agents, where you run the server, its database, and the sandboxes, the deployment is the unit of isolation. It is built for exactly one tenant and for work at exactly one trust level. Adding more environments to a deployment doesn't change that, because environments in the same deployment don't keep trust levels apart. A second tenant, or a second trust level for the same tenant, calls for a second deployment.